**Describing a local MCP server to a Python agent**

To give an agent a locally run MCP (Model Context Protocol) server, a developer states three things: a name for the server, the command to run, and that command's arguments. The Claude Agent SDK for Python expresses them as a plain dictionary. For the Git server, run through `uv` and pointed at a repository root stored in `git_repo_root`, it reads:

```python
git_mcp = {"git": {"command": "uv", "args": ["run", "python", "-m", "mcp_server_git", "--repository", git_repo_root]}}
```

The agent picks up this dictionary when it is handed to `ClaudeAgentOptions` as `mcp_servers=git_mcp`.